Mei reviews an internal HR assistant that answers from policy documents. Some replies sound fluent and stay on subject, yet they skip the one point the employee needed. She wonders whether automated grading would be fooled by them.

The end-to-end evaluation in the Claude Cookbook guide "Retrieval augmented generation" (July 2, 2024) recorded such a case. Claude 3.5 Sonnet acted as judge, comparing a Generated Answer from the system with a reference Correct Answer. The question concerned how Claude 3-era Opus and Sonnet handled missing information. The reference said Opus was more likely to ask the user, while Sonnet tended to infer reasonable values. The Generated Answer discussed the same topic but made other claims, about chain of thought, transparency and ambiguous queries. The judge returned `<is_correct>false</is_correct>` because the key distinction was missed.

Mei should put the deciding point in each reference answer so the judge can check for it.